**Stop reason in a structured outputs stream**

The stop reason tells a client why Claude's response ended. In a streamed structured outputs request on the Claude API, it is found in the `message_delta` event, and it should be checked before the output is used. The check matters because a refusal or the token limit can end a response early, so having received pieces of JSON doesn't establish that the response ran to completion.